Aggregate pass rates can hide meaningful gaps in AI-generated lesson materials. For that reason, tracking the pass rate of each criterion across a suite of prompts may serve better than a combined score, depending on the situation. Because every criterion is scored independently, a single failure is informative: failing `R2` points specifically to cognitive demand. This advice comes from the evals README of the GitHub repository anthropics/k12-teacher-skills.